When Claude Code sessions start consuming more context than before, one possible cause is that browser tools and their instructions are being kept loaded all the time. This happens when Chrome is set to connect automatically. The remedy is to attach the browser on demand: pass `--chrome` when launching `claude` in a terminal, or type `@browser` in the VS Code prompt box. Switch the automatic connection off through `/chrome`, where the setting responsible is the Claude in Chrome option **Enabled by default**.